Nadia sits down to write instructions for her repository's automated reviewer with two questions. She is looking for the schema the file must follow, and she would like every review laid out as a table like her team's manual reviews.

For Code Review, the pull request reviewer in Claude Code, `REVIEW.md` is freeform Markdown, so she can use ordinary headings, sentences and bullets:

```markdown
# Review instructions

## Always check

- New API routes have an integration test
```

The table is out of reach, though. `REVIEW.md` changes what a review finds and reports, and it doesn't change the format of the review. Nadia drops the layout request and spends her lines on severity definitions, a cap on minor comments, paths to skip and team rules. Some such instructions need the root file on a protected default branch.